`version`, the optional field on an Agent Skill entry in the Claude Messages API `container` parameter, is formatted according to where the Skill comes from. Anthropic Skills take a date-based value like `20251013`. Custom Skills take a version ID like `skver_01AbCdEfGhIjKlMnOpQrStUv`. The value `latest` is valid for either. These Python entries illustrate the two formats:

```python
{"type": "anthropic", "skill_id": "pptx", "version": "20251013"}
{"type": "custom", "skill_id": "skill_01AbCdEfGhIjKlMnOpQrStUv",
 "version": "skver_01AbCdEfGhIjKlMnOpQrStUv"}
```